"If I make a figure while chatting with Claude, where do I see it, and can I change it later?" A medical writer asks this before she starts on graphics for a review article, because her figures usually go through several rounds of revision.

With the BioRender connector from the Claude marketplace, results and previews appear right in the Claude conversation. When she searches BioRender's scientific templates or generates a first-draft figure with AI, she views what comes back in the same place where she asked for it.

For the revisions, every item links back to BioRender. She follows the link, opens the item in BioRender, and keeps editing it there. The conversation shows her the results and previews, and BioRender is where further editing takes place.